**Identifying the people behind a library decision**

A missing reviewer on a resolved organization library submission does not prove that nobody reviewed it. In Anthropic's Compliance API feed, `GET /v1/compliance/activities`, an `org_library_submission_resolved` record names no reviewer if the skill or plugin was accepted with no review, which `publish_policy` shows as "open". It also names none if the reviewer's account was already deleted when the record was written. The deciding library reviewer otherwise appears in `reviewed_by_user_id`, and the submitting member appears in `submitted_by_user_id`.